To brief new ad concepts against what a competitor is running, an advertiser first needs to see that brand's live ads. The public ad libraries hold those Meta and TikTok ads, and Adspirer Social Ads retrieves them for any brand. Its Claude marketplace listing says this competitor ads research is built in and shows the creative and angles in use.